Millennium's digital risk analyst, an AI teammate the investment firm was co-developing with Anthropic as of August 2026, retains and recalls information over time. According to Anthropic, it applies reasoning capabilities to help explain daily risk changes. The analyst's findings are not the final step, because Millennium's human risk managers then validate and enrich them.